The base protocol in the Model Context Protocol (MCP) specification, version 2026-07-28, has three key characteristics. Messages use the JSON-RPC format. Requests are stateless and self-contained. Capability negotiation takes place per request. These traits describe how MCP clients, the connectors inside a host LLM application, communicate with MCP servers, the services that provide context and capabilities.